**Q: Deal-level tools in the Morningstar Credit Analytics connector for Claude: which ones?**

Morningstar's listing in the Claude marketplace shows ten tools whose names begin with "Deal":

- DealSearch
- DealDetail
- DealLoans
- DealBonds
- DealTopLoansSummary
- DealLossForecast
- DealCommentary
- DealNoteworthyMetrics
- DealBreakdowns
- DealSurveillanceDashboardUi

These ten make up the largest group among the 22 tools listed for Morningstar Credit Analytics, a connector described as offering "Structured credit insights and analytics." The remaining tools carry loan, newsflash, explorer and portfolio names.